**Three factors in picking a Claude model**

What a model can do, how quickly it responds, and how much it costs all bear on the decision of which Claude model to build with. A developer deciding between Claude Opus 5.6 and Claude Haiku 5.5, for instance, balances those three considerations for the workload at hand. Anthropic's guidance on weighing capabilities, speed, and cost is titled "Choosing the right model" and is found at https://platform.claude.com/docs/en/about-claude/models/choosing-a-model.